Most lesson plans from a teacher-support site come out of one shared agent in Claude Managed Agents. A substitute teacher asks for a single plan written for someone who has never met the class. The developer's first idea is to edit the shared agent from Ruby, run the job and edit it back.

That workaround touches something everyone uses, because `client.beta.agents.update` creates a new version whenever it changes the agent. The better fit is a per-session override. The `agent` argument of `client.beta.sessions.create` has a form called `agent_with_overrides`, which changes `model`, `system_` (the system prompt) or `tools` for the session being started. The override applies to that session only.

The agent must still exist beforehand. The exact Ruby shape of `agent_with_overrides` should be looked up in the Ruby SDK repository or the docs, not guessed from cURL or another language's SDK.